**Q: Month-over-month figure in the Zoom plugin's usage dashboard: how is it computed?**

The `getUsageDashboard()` example in the Zoom plugin's Minutes Calculation for Billing guide subtracts last month's Video SDK participant-minutes from this month's, divides the difference by last month's figure and multiplies by 100. Participant-minutes are the summed session durations of all participants. The result is formatted with one decimal place and a percent sign:

```javascript
monthOverMonthChange: (
  (usage.totalParticipantMinutes - previousUsage.totalParticipantMinutes) /
  previousUsage.totalParticipantMinutes * 100
).toFixed(1) + '%'
```

Here `usage` holds the current month and `previousUsage` the month before. If last month totalled 1,000 participant-minutes and this month stands at 1,250, the field reads `25.0%`. The value sits in the dashboard's `previousMonth` part.